**Workspaces that lost a user profile to a delete**

Once deleting a user profile has removed it from a Workspace on the Claude platform, that Workspace cannot have a user profile attached again. Anyone who needs a Workspace for the user profile has to create a new one. The Workspaces API reports this condition, caused by the earlier delete, as an HTTP 400 response whose error code is `user_profile_cleared`.